A single JSON file stores the outcome of a review in Anthropic's Prior Authorization Review Skill. It opens with two fields that identify the request and date the decision:

```json
  "request_id": "...",
  "decision_date": "ISO datetime",
```

Four objects follow. `decision` and `audit` record the outcome and the review details, `rationale` explains the reasoning through `summary`, `supporting_facts` and `policy_basis`, and `notification` tracks the provider letter through `letter_file` and `sent_date`. The Decision & Notification subskill writes this record to `waypoints/decision.json`.